A greenhouse-monitoring product gets a "bare run" button for debugging its plant-care assistant. The developer blanks every setting at once for that run, and the request comes back as a 400.

In Claude Managed Agents, the `agent_with_overrides` form changes an agent's configuration for a single session, and `null` (or `[]` for a list field) clears a field. That always works for `system` and `skills`. The other three fields have limits:

- `model` can never be cleared; `model: null` fails with 400 `agent_model_required`.
- Clearing `tools` returns 400 if the session's effective `skills` is non-empty.
- Clearing `mcp_servers` returns 400 if the effective `tools` still holds an `mcp_toolset` referencing one of the agent's servers.

Omitting `model` inherits it, so this Python SDK `agent` value, passed to `client.beta.sessions.create()`, avoids all three:

```python
agent={
    "type": "agent_with_overrides",
    "id": agent.id,
    "system": None,
    "skills": [],
    "tools": [],
    "mcp_servers": [],
}
```